Out of habit, the maker of a birdwatching field-notes app leaves every optional-looking box empty on Google permission prompts. Today she did the same, and Claude's web console says it can't connect and asks her to try again.

That result matches a known cause in Claude Models on Google Cloud (Anthropic managed). When someone opens the Claude Console, Google might show a consent screen asking to allow it. If the screen includes a checkbox labeled **See, create, edit, and delete your Anthropic-managed Claude Platform resources** and it stays unselected, the Claude Console can't connect.

On her next attempt she should select the Google account she uses in the Google Cloud console, select that checkbox if Google shows it, and click **Continue**. The consent screen concerns the Claude Console alone; API and SDK calls from her app's code aren't subject to it.